`@mcp.resource` is the FastMCP decorator that exposes data as a resource on an MCP server, as shown in the Python MCP server guide of Anthropic's mcp-builder skill (anthropics/skills repository). FastMCP is the high-level server framework in the official MCP Python SDK. The decorator takes a URI template, and the variable in braces becomes a parameter of the decorated function. Here `{name}` arrives as the `name` argument:

```python
@mcp.resource("file://documents/{name}")
async def get_document(name: str) -> str:
    document_path = f"./docs/{name}"
    with open(document_path, "r") as f:
        return f.read()
```